**My search tool's description lists the currently available indexes so Claude picks a valid one. Is a dynamic description a problem?**

Yes, once the listing changes during a conversation. The Claude API's preserved-thinking prefix check compares what came before a replayed `thinking` block, and that covers the text of your tool definitions, not just their names. Unchanged names with different description or schema text give the pattern `tool_schema_changed`, kind `tools_changed`. The `prefix_diff.py` script reports it as `tools: X description changed at char N`. A live listing is one cause; a date, a refreshed token or a version inside a description does the same.

Freeze each tool's text for the life of the conversation. Store the definitions as you sent them and replay those exact definitions, rather than rebuilding them from templates or current state.